The Claude Code security review GitHub action identified a remote code execution vulnerability in Anthropic's own code, the company reported on August 6, 2025. The week before, its team had built a new feature for an internal tool that relied on starting a local HTTP server meant to accept local connections. The action found that the vulnerability was exploitable through DNS rebinding, and it was fixed before the pull request was merged.